**Can my Go tool handler just return a string?**

*I was going to write my handler as returning `(string, error)` for the tool runner in the Claude Go SDK. All it sends back is a bit of text. Is that the right signature?*

No. A handler, the function that the tool runner (beta) executes when Claude calls your tool, has the signature `func(ctx context.Context, input MyInput) (anthropic.BetaToolResultBlockParamContentUnion, error)`, where `MyInput` stands for your own input struct. For a text result, set the union's `OfText` field to a pointer to an `anthropic.BetaTextBlockParam` and return `nil` as the error. The handler below can be passed as the third argument to `toolrunner.NewBetaToolFromJSONSchema`.

```go
type MyInput struct {
	Location string `json:"location" jsonschema:"required"`
}

handler := func(ctx context.Context, input MyInput) (anthropic.BetaToolResultBlockParamContentUnion, error) {
	return anthropic.BetaToolResultBlockParamContentUnion{
		OfText: &anthropic.BetaTextBlockParam{Text: "20°C, Sunny"},
	}, nil
}
```